Supplying Claude Desktop with a Claude API key and with custom inference headers takes two managed settings at different JSON depths. The API key is a string inside `credential`, while the headers object sits directly under `inference`:

```json
{
  "inference": {
    "credential": { "apiKey": "<string>" },
    "customHeaders": "<object>"
  }
}
```

The plist or registry names are `inferenceAnthropicApiKey` and `inferenceCustomHeaders`, both from v1.8089.0, released 2026-05-19. An older configuration that mentions `inferenceGatewayHeaders` is using the name that the headers key had before that release renamed it.